How a program singles out one cause of a Claude API error depended on the SDK language after November 4, 2026. A Go program had a constant for each cause, while the SDK in other languages supplied a dedicated exception class for each one. Both forms belonged to the feature called error codes, and developers had to move to the latest SDK version before either was available.